Duplicate `AGENTS.md` content in a Claude Code session's context can come from an old workaround. When Claude reads `AGENTS.md` directly, as v2.1.277 and later can, the instructions are already loaded once, and anything that prints the file again contributes another copy. The setup to look for is a `SessionStart` hook that outputs `AGENTS.md`; remove it when direct reading is in effect.